A retired schoolteacher named Howard believes the payment for his paid Claude plan qualifies for money back under Anthropic's Terms of Service, but he can't find where to ask. The request goes through the support messenger inside his Claude account, and it applies to payments that the Terms of Service define as refundable.

1. Log in and click the initials or name in the lower left corner.
2. Select "Help," then "Get help."
3. Open the messenger on the right side of the window.
4. Click "Send us a message."
5. Click "Accept," then "Claude Refund Request."
6. Select a refund reason.
7. Follow the prompts, which check eligibility.

If the check finds Howard eligible, he stays in the support messenger and continues there to cancel the plan and receive the refund.